**I assumed Claude's Inference hooks were a logging callback that fires once the model has answered, basically the Compliance API with webhooks. Is that right?**

No, the timing is different. Inference hooks act inline, before inference runs. When a user in a Claude Enterprise organization submits a governed prompt, Anthropic sends the transcript to your organization's AI security server (an HTTPS service that you or your security vendor run) and waits for an allow or deny verdict. A denied request never reaches the model. The Compliance API is the feature that acts after the fact, retrieving records of what already occurred. You can use a hook for archiving by storing each transcript and always returning `allow`, but that call still happens ahead of inference.